What format a trade study memo takes depends on whether the plant has its template, a controlled document, on file. With one available, the memo follows it. Without one, the memo falls back to a plain neutral format, and the missing template is named. In neither case does the memo adopt the house artifact style, although a separate internal comparison view may. These formatting rules belong to the trade-study-report skill of the Claude for Manufacturing plugin.